**Q: Where is it written down which decisions a given MCP working group takes at which level? And can our Lead simply edit that when it gets in the way?**

Look in the group's charter. Each Model Context Protocol (MCP) working group's charter contains an Authority and Decision Rights table, which records the decisions the group takes at each level.

A Lead cannot rewrite the table alone. It is approved together with the charter, and it is changed through the process for amending a group's charter. In that process a Lead, a Facilitator or a Core Maintainer proposes the change, Core Maintainers approve it, and the change is recorded in the charter's Changelog.